Halfway through a database migration discussion, Sofia wants to explore a second approach without abandoning the first. Her habit has been to open another terminal and paste in a summary of the conversation so far.

Claude Code's `/fork` command replaces that workaround. In v2.1.212, `/fork` in an interactive session began copying the conversation into a new background session, a full conversation that runs with no terminal attached, while the original keeps running. The copy gets a row in agent view, the research-preview screen opened with `claude agents`. The same release moved the command's earlier forked-subagent behavior to `/subtask`, so a colleague who relied on the old behavior types `/subtask` instead. One exception applied: with agent view turned off, `/fork` kept the forked-subagent behavior.